`kyc-rules` is one of the skills in the KYC Screener plugin on the Claude marketplace. It applies the firm's KYC/AML rules grid (KYC is know your customer, AML is anti-money laundering) to an onboarding record that has already been parsed. The skill assigns a risk rating, lists every rule outcome with the rule cited, and flags what is missing or escalation-worthy. It is meant to be used after `kyc-doc-parse`, the plugin's skill for parsing onboarding packets.